**March 2, 2026: authorization for joining outside meetings with the Zoom Meeting SDK**

March 2, 2026 is the start date of an authorization rule for apps built on the Zoom Meeting SDK. From that day, an app that joins a meeting outside its own account must be authorized to do so. The warning appears in the Meeting SDK reference for Windows that ships with the partner-built Zoom plugin, a Claude plugin for planning, building and debugging Zoom integrations, found in the anthropics/knowledge-work-plugins repository on GitHub.